Mei teaches a web development course and wrote her first plugin catalog for students in a plain text editor. She suspects a stray comma somewhere and can't remember whether she filled in everything mandatory. Rereading the file line by line has not helped.

Claude Code has a command for this. Her file is the `marketplace.json` of a plugin marketplace, saved in the `.claude-plugin/` folder, and she can check it from the shell:

```bash
claude plugin validate ./my-marketplace
```

If the file isn't well-formed JSON, the output reads `json: Invalid JSON syntax: <reason>`, with the cause in place of `<reason>`. If a required field is absent, the message names that field, as in `owner: Invalid input`. The file requires a `name`, an `owner`, and a `plugins` array, so that particular message tells Mei to add the `owner` field.